**Q: We have a team meeting about adopting AI agents. Any good discussion questions? I'd love something that gets people talking honestly.**

Claude Academy's course "Building Effective Human-Agent Teams" offers two reflection questions about readiness for multiplayer AI, meaning agents joining the team's work. The first asks which of the five readiness questions your team would disagree about most. Those five cover whether information is open and searchable, whether owners are written down with agents included, whether every teammate has the right tools, whether an agent's key work gets checked before a person sees it, and whether a written north star (a clear goal) exists. The second asks what your team keeps private out of habit that could deliberately be made open.